**Claude Tag in production at Anthropic**

Claude Tag, the product that has Claude working in a team's Slack channels, is used in production by Anthropic itself. Its role there is first responder for CI/CD failures, that is, failures in continuous integration and delivery pipelines. Anthropic describes how it runs this in a blog post at `https://claude.com/blog/ai-ci-cd-on-call`. Other organizations can set up Claude Tag on a Team or Enterprise plan.